Code execution and file creation in Claude is used, once enabled, by describing the need in a message, for example "Create an Excel spreadsheet to track monthly expenses" or "Convert this document into a PowerPoint presentation." Claude then generates the file. It helps to start with simple tasks before moving to complex workflows, and to be specific about structure, content and formatting. The output may need review and refinement to meet exact requirements.